Unlinking a linked cloud account is not a self-service action in Anthropic's Verification Portal, and neither is moving the account to another Anthropic organization. For either change, contact your Anthropic account team or Anthropic support. This holds for all three kinds of linked account: an AWS account, a Google Cloud project, and an Azure subscription.